A coworking operator is closing one of its buildings. Its Python offboarding script should remove the door-access login that Claude used from Slack and write the removed identifier to a log.

The login is a credential in a Claude Tag Bundle, which stores secrets for outside services. The Claude Tag API (beta, Claude Enterprise organizations only) deletes it when given the credential ID and the Bundle ID, using an Enterprise Admin API key with `write:claude_tag`:

```python
import anthropic

client = anthropic.Anthropic()

deleted = client.beta.organization.claude_tag.bundles.credentials.delete(
    "apc_01SvpyRQK3nN6eH9uhRA7n1q",
    bundle_id="capp_011CZkZjLP1cWxj5EtMmdgbq",
)

print(deleted.bundle_credential_id)
```

`deleted.bundle_credential_id` is the value to log. The call works only for credentials that aren't read-only; one whose `read_only` is `true` must be deleted in claude.ai. Deleting can't be undone, and the secret stays valid at the door-access service until it's revoked there.